Half-forwarding a beta feature breaks the request. Imagine a gateway that copies the JSON body to the Claude API untouched but rebuilds the headers and leaves out the caller's betas. A caller using a model with preserved thinking sends a thinking binding setting, the setting arrives with no beta header, and the response is a 400 error. The setting is `thinking.block_binding`, and the missing beta is `thinking-binding-controls-2026-08-01` in the `anthropic-beta` header.